# Four boundaries that end generation in the Claude Messages API

Generation can stop because the output ran into a boundary. The Claude Messages API names the boundary in the response's `stop_reason` field, which has nine values: `end_turn`, `max_tokens`, `stop_sequence`, `tool_use`, `pause_turn`, `refusal`, `model_context_window_exceeded`, `server_timeout` (beta) and `schema_enforcement_failed`. Four of them are compared here by who sets the boundary.

**Two boundaries come from request parameters.** The `max_tokens` parameter caps the output, and a response that reaches the cap reports `max_tokens`. The remedy is a higher cap or a further request that continues the response. The `stop_sequences` parameter lists custom strings that end generation, and emitting one of them yields `stop_sequence`. A second top-level field, itself called `stop_sequence`, identifies the string that matched.

```python
client = anthropic.Anthropic()
response = client.messages.create(
    model="claude-opus-5-6",
    max_tokens=1024,
    stop_sequences=["END", "STOP"],
    messages=[{"role": "user", "content": "Generate text until you say END"}],
)
if response.stop_reason == "stop_sequence":
    print(response.stop_sequence)
```

**One boundary comes from the model.** A response that fills the model's context window reports `model_context_window_exceeded`, and the application regards that output as truncated.

**One boundary comes from the API.** The beta value `server_timeout` applies to requests that have Resumable Messages enabled, a beta feature under which one turn can span several requests. It signals that the API ended the request at or before its server timeout. This output counts as truncated too. The third top-level field, `stop_details`, decides what happens next: when `stop_details.resumption` has the type `available`, the application resumes the turn.

Enabling Resumable Messages also changes how `max_tokens` and `model_context_window_exceeded` are handled, because both then follow that feature's own procedure.